Model support for fast mode, the Claude Platform feature that raises output tokens per second, comes in three statuses. Claude Fable 5.2, Claude Mythos 5.2 and Claude Opus 5.5 have it available. Claude Opus 5 has it in research preview. Claude Opus 5.6 has it on two platforms: Claude Models on Google Cloud (Anthropic managed) and Claude Models on Google Cloud (Google managed). Platforms vary per model, so confirm the pairing of model and platform before use.